**Porting a session file listing from the SDK to a terminal and a bare HTTP request**

*My SDK version passes `betas: ["managed-agents-2026-04-01"]` when it lists a Claude Managed Agents session's files. What's the equivalent elsewhere, or can I drop it?*

You can't drop it. Filtering the file list by `scope_id`, which holds the session's ID, requires the Managed Agents beta header, and you supply it explicitly outside the SDK too. A raw HTTP request sends this header:

```
anthropic-beta: managed-agents-2026-04-01
```

With the `ant` command-line tool, add the `--beta` flag:

```
ant beta:files list --scope-id <session-id> --beta managed-agents-2026-04-01
```

This listing is the exception among Files API requests. The Files API is out of beta and otherwise works without a beta header.